The Origin plugin for Claude provides two tools, named `analytics_describe_schema` and `analytics_query`. Both appear under Tools in its Claude marketplace listing on claude.com, which describes Origin as a way to see what AI agents are doing across an endpoint fleet without leaving Claude.